A first pull request to anthropics/anthropic-sdk-rust, the repository of the Anthropic SDK for Rust, draws a comment from a bot that asks for a signature. The author signs by posting a reply to that comment, and each contributor has to do so only once. Until that is done, Anthropic cannot accept the contribution. The bot is the CLA bot, and the document being signed is the Contributor License Agreement, found in the file `CLA.md`.